**Worked Example: One Agent Project, Three DataRobot Skills**

Suppose a developer is creating an AI agent on DataRobot and has added DataRobot Agent Skills from the Claude marketplace (claude.com/marketplace/plugins/datarobot-agent-skills). The plugin's listing says it covers AI/ML workflows including model training, deployment, predictions, feature engineering, monitoring, explainability, data preparation, App Framework CI/CD, and external agent monitoring. Here is how three hypothetical requests line up with the skill descriptions.

**Request 1: "I want to code an agent with LangGraph, starting from the DataRobot agent template."** This matches `datarobot-agent-assist-build`, which is meant for designing, building, coding, or deploying an AI agent on DataRobot. Both LangGraph and the DataRobot agent template are terms its description lists as signals. Others include CrewAI, LlamaIndex, NAT, agent_spec.md, and dress rehearsal.

**Request 2: "Switch this project over to LLM Gateway."** LLM stands for large language model, and configuring LLM integration for a DataRobot agent application is the job of `datarobot-agent-llm-selection`. The skill helps move between whichever LLM integrations the project supports, LLM Gateway among them. Had the developer asked to change the LLM model instead, the same skill would apply.

**Request 3: "Set up a pipeline for my application template in GitHub Actions."** The relevant skill is `datarobot-app-framework-cicd`. It gives guidance on CI/CD (continuous integration and continuous delivery) pipelines for DataRobot application templates. GitHub Actions is one of the tools it names; the other two are GitLab and Pulumi for infrastructure as code.